**Coming from plain request-then-response APIs: I send the prompt and then subscribe for output, correct? Starting out with Claude Managed Agents in Rust.**

Reverse those steps. A session's event stream delivers only events later than the moment it was opened, so sending the message first can miss events. With the Managed Agents beta methods under `client.beta()`, open the stream, send the user message, then read:

```rust
use anthropic::types::beta::sessions::events::{BetaManagedAgentsEventParams, EventSendParams};

let events = client.beta().sessions().events();
let mut stream = events.stream(&session.id).await?;

let message = BetaManagedAgentsEventParams::user_message("List the files in the project");
events
    .send(EventSendParams::builder().session_id(&session.id).events([message]).build())
    .await?;

while let Some(event) = stream.try_next().await? {
    // match on event
}
```

Here `session` is the value returned by `client.beta().sessions().create(params).await?`.